The Docker pattern for a Meeting SDK Linux bot in the Zoom plugin (anthropics/knowledge-work-plugins) is a multi-stage build on `ubuntu:22.04`. Its first stage, `builder`, installs the build tools and libraries, unpacks whichever SDK version matches the wildcard `zoom-meeting-sdk-linux_*.tar.gz`, and compiles the app with CMake and `make`.

```dockerfile
FROM ubuntu:22.04 AS builder

# Install dependencies (stable)
RUN apt-get update && apt-get install -y \
    build-essential cmake \
    libx11-xcb1 libxcb-xfixes0 libxcb-shape0 \
    libglib2.0-dev libcurl4-openssl-dev

# Copy SDK (any version)
COPY zoom-meeting-sdk-linux_*.tar.gz /tmp/
RUN cd /tmp && tar xzf zoom-meeting-sdk-linux_*.tar.gz

# Build app
COPY . /app
WORKDIR /app
RUN cmake -B build && cd build && make
```